**The `redirectHost` field of `inferenceVertexWorkforceOidc`**

`redirectHost`, a field of `inferenceVertexWorkforceOidc`, changes the host in the redirect URI for Claude Desktop on 3P's Workforce Identity sign-in to Google Cloud's Agent Platform (formerly Vertex AI). The app uses `127.0.0.1` by default, and most identity providers (IdPs) do not treat it as interchangeable with `localhost`, so register the URI with `127.0.0.1`. If the IdP accepts only `localhost`, set `redirectHost` to `localhost` and register `http://localhost/callback`. When the `redirectPort` field also fixes a port, register `http://localhost:<port>/callback`.